Hana manages Claude Enterprise at a publisher and wants only the seasonal interns kept out of Claude's phone apps. A custom role carrying a mobile app restriction does this, on Enterprise plans only:

1. In Organization settings > Roles, create or open a custom role.
2. Select an option on the Restrictions tab.
3. Click "Save."
4. Assign the role to a group and add the interns to it.
5. On the Members page, set each intern's role to Custom.

From then on, the interns have only the access their custom roles grant. Hana should review the role before saving. A new role begins with every capability, connector and model the organization allows, and access adds up across custom roles, so she must switch off whatever the interns shouldn't have.